**Decision guide: which Claude tool fits a teaching task?**

Anthropic presents several tools to educators who use Claude for Teachers, its free offering for US K-12 teachers and districts. The guide below matches each task to the tool that Anthropic describes for it.

**If the same job keeps coming back, use Claude Cowork on a schedule.** Anthropic positions Cowork as a way to cut down on repetitive work. The teacher sets up a task once, and Claude handles it on a schedule. Newsletters, lesson folders and resource lists are the examples given.

**If a lesson plan needs writing or revising, start a new one or use Cowork.** Educators can create new lesson plans, or use Cowork to update files that already exist on their desktop. Claude draws on Learning Commons, a connectable curriculum service, for state standards, and on materials from Illustrative Mathematics and OpenSciEd.

**If an idea needs to become classroom material, use Claude Design.** The teacher describes a handout, slide deck or worksheet, and Claude builds a design draft. Editing it and choosing what to share remain with the teacher.

**If information is spread across websites, use Claude in Chrome.** Claude reads web pages in Chrome, pulls the information that the teacher needs and compiles it while the teacher works on something else. No copying and pasting is required.

**If the output must follow a fixed format, use Claude Skills.** Skills for lesson planning and differentiation are built in already. A teacher can also customize a Skill, such as a rubric or a report-card format, which Anthropic says Claude then follows every time.